`workspace_ids` is an optional filter on the `anthropic_telemetry_destinations` data source of the Anthropic Terraform provider. It takes a list of workspace IDs in the `wrkspc_...` form and returns only the destinations that cover at least one of those workspaces. At most 100 IDs may be sent, and they go as `workspace_ids[]`. An empty list matches nothing.

```hcl
data "anthropic_telemetry_destinations" "for_workspace" {
  workspace_ids = ["wrkspc_..."]
}
```